**Implementation notes for a coding agent's conversation loop (Python SDK)**

A coding agent calls the Claude Messages API many times in one task. These notes cover the model and the handling of history.

*Model.* Start with Claude Opus 5.6 (`claude-opus-5-6`), the recommended default for most work, complex agentic coding among it. Claude Fable 5.2 (`claude-fable-5-2`) is the next step for the hardest long-running agentic and research tasks, and it costs 2x Claude Opus 5.6 pricing. Both require 30-day data retention, unless the organization qualifies for zero data retention.

*History.* No state carries over between requests by default, so each call includes the full conversation. A turn adds two messages: the `assistant` message, then the next `user` message.

```python
import anthropic

client = anthropic.Anthropic()
history = []

def turn(content):
    history.append({"role": "user", "content": content})
    message = client.messages.create(
        model="claude-opus-5-6",
        max_tokens=1024,
        messages=history,
    )
    history.append({"role": "assistant", "content": message.content})
    return message
```

The function stores the response's entire `content` array without editing it. Pulling out only the text would drop other blocks, and during tool use the `thinking` and `tool_use` blocks have to return exactly as the API sent them. Mixing the user's strings with these arrays is valid, since `content` in a request can be either a string or an array of blocks.

*Append, don't rewrite.* Once a request has gone out, its `system` prompt, its `tools` and its messages stay as they are for the rest of the conversation. Rewording an early message or swapping the tool list midway breaks this rule. After such a change, sending `thinking` blocks back to a model with preserved thinking can produce a 400 error.